The bucket that you build in Amazon S3 lives in your cloud account, while Anthropic keeps a separate record of it. That distinction matters when you read Admin API requests for customer-owned storage, the Enterprise Frontier Safeguards (beta) feature that keeps Sealed Safety Data in a customer's bucket. The API's name for Anthropic's record is External Storage, so a request about an External Storage refers to the record and not to the S3 bucket itself.